**Reference card: the wire format of keep-tail compaction**

*Definition.* Keep-tail compaction condenses the early part of a Claude conversation into a compaction block and leaves the latest turns untouched after it.

*Status and platforms.* The feature is in beta on select models. It is offered on the Claude API, Amazon Bedrock, Amazon Bedrock (`bedrock-runtime`), Claude Platform on AWS, Claude Models on Google Cloud (Google managed) and Microsoft Foundry.

*Beta name.* The header value is `compact-2026-09-04`. Two requests need it: the one that asks for the summary and the one that carries on after the block. Python SDK callers write `betas=["compact-2026-09-04"]` in `client.beta.messages.create`. On `bedrock-runtime`, access is through the InvokeModel API and the beta travels in the request body.

*Request 1, compaction.* Imagine a garden-planning chat that has two turns and should keep the second. Only the first exchange is submitted:

```json
{
  "model": "claude-opus-5-6",
  "max_tokens": 16000,
  "messages": [
    {
      "role": "user",
      "content": "I have four raised beds. Suggest a vegetable for each."
    },
    {
      "role": "assistant",
      "content": "Try tomatoes, carrots, beans, and kale, one per bed."
    }
  ],
  "compaction": { "type": "summarize" }
}
```

The second turn is deliberately absent from `messages`.

*Request 2, continuation.* Its messages are arranged in this order:

1. The block that request 1 returned.
2. The kept turn, copied unaltered from the history. If it contains thinking blocks, they go along too.
3. The user's new message.